**A permit desk that prunes one lookup at a time**

A city's building-permit assistant mixes quick code lookups with slow zoning analyses whose reports are long. Automatic pruning of old tool output is turned on, yet the zoning reports never disappear, and nearly every new lookup comes with a cache miss.

The pruning is context editing with `clear_tool_uses_20250919` on the Claude Messages API, and the zoning analyses are async tools, whose results can arrive in later messages. This strategy leaves every async call and all its results in place, even after the call has ended.

Those retained reports can keep the prompt over an `input_tokens` trigger, the default trigger type. Each new ordinary result can then cause an older one to be cleared, and each clearing invalidates the prompt cache. Setting `clear_at_least` makes the strategy clear in larger batches. The zoning reports still stay in the prompt.